Every Sunday night, sales operations lead Lucía leaves her laptop open and plugged in on the kitchen counter so that Claude's scheduled Monday-morning summary will get done. She would prefer to shut the lid, and to pick up the same work from her phone on the train.

Claude Cowork sessions in the cloud fit this need. They run tasks on Anthropic's infrastructure instead of the member's own machine. As a result, work continues across desktop, web, and mobile, and scheduled tasks run when the laptop is closed and no device is online. On Team and Enterprise plans, the organization-wide "Run Cowork in the cloud" toggle in Organization settings > Cowork governs this. It is on by default for Team. For Enterprise it is off by default, and an owner must turn it on and grant the capability to a group with custom roles.